**How does Claude learn that I blocked its call?**

*First agent, so bear with me. My Python code on the Claude API refuses a refund when there's no approval stored. With async tools, what do I send back?*

Send a failed result for that call. The function behind the tool returns `status: "failed"` and a `content` string that explains the refusal:

```python
if refund_id not in approved_refunds:
    return {
        "status": "failed",
        "content": f"Refund {refund_id} has no approval on record. Nothing was paid.",
    }
```

Here `approved_refunds` is a store that only your approval system fills. Your agent loop then takes the returned `status` and `content` and puts them in the `tool_result` block for that call. Expect to use this path: Claude keeps working while an async call runs, so it can request the refund before the approval has passed.